For a budget slider in a model-comparison website, a developer needs the top of the scale: the most expensive Claude model listed. She guesses one of the newest.

The ceiling belongs to two older models, Claude Opus 4.1 and Claude Opus 4. Each is listed per million tokens (MTok) at $15 for base input and $75 for output. Writing a prompt prefix costs $18.75 in the 5-minute prompt cache and $30 in the 1-hour cache, and cache hits and refreshes cost $1.50. No other listed model reaches those figures. Claude Fable 5.1, for comparison, is $10 input and $50 output.

Her site should also mark both as retired, with exceptions. Claude Opus 4.1 remains on Claude Models on Google Cloud (Google managed) and on Bedrock. Claude Opus 4 remains on Claude Models on Google Cloud (Google managed).